`android.md`, `authorization.md` and `signature-playbook.md` are the three files listed under "Next" on the iOS Meeting SDK pointers page of the Zoom plugin's meeting-sdk skill, in Anthropic's knowledge-work-plugins repository. The first holds the Android equivalents of the iOS pointers. The other two explain auth and signature concepts that are shared across platforms.